Two steps get a user-defined tool's input delivered as it is generated on the Claude API. First, make the request a streaming one; in the Python SDK that means `client.messages.stream(...)`. Second, mark each tool that should skip server-side buffering and validation, which is fine-grained tool streaming. The marker is the field `eager_input_streaming` with the value `true`:

```python
import anthropic

client = anthropic.Anthropic()

with client.messages.stream(
    model="claude-opus-5-6",
    max_tokens=65536,
    tools=[{
        "name": "save_note",
        "description": "Save a note",
        "eager_input_streaming": True,
        "input_schema": {
            "type": "object",
            "properties": {"text": {"type": "string"}},
            "required": ["text"],
        },
    }],
    messages=[{"role": "user", "content": "Save a long note about tides."}],
) as stream:
    final_message = stream.get_final_message()
```